A daily podcast whose production is handled by Claude Cowork could not exist without it, according to the man behind the show, who also teaches Claude to other solo founders. Anthropic's Lina Ochman cited him in September 2026 when describing how small business owners learn AI from one another. He is Pat Miller, and he runs both the podcast and a nationwide solopreneur group under the name Small Business Owners Community.